Setting `effort` on an individual message, scoping a system message to a turn with `clear_at`, receiving progress updates via `thinking.display: "updates"`, and content provenance are all additions over Claude Fable 5 that arrived in the Fable line with Claude Fable 5.1. The same release raised quality in computer use, vision, retrieval from long contexts, research over multiple steps, document, spreadsheet and slide work, and agentic coding that runs for a long time. Its ID is `claude-fable-5-1`.